**Q: In the `build-mcp-app` chart template, I assume the summary and the chart points come back as two separate content blocks, one for reading and one for parsing?**

They share one text block. The display-only chart template of the `build-mcp-app` skill (mcp-server-dev plugin, anthropics/claude-plugins-official) has the tool return a human-readable summary line, then a blank line (`\n\n`), then `JSON.stringify` of the data points. The widget's `app.ontoolresult` handler, which receives the tool's result, reads `content[0].text`, locates the blank line, parses everything after it as JSON and draws on a `<canvas>`:

```javascript
app.ontoolresult = ({ content }) => {
  // Parse the JSON points from the text content (after the summary line)
  const text = content[0].text;
  const jsonStart = text.indexOf("\n\n") + 2;
  const points = JSON.parse(text.slice(jsonStart));
  drawChart(document.getElementById("chart"), points);
};
```